**Everything else I call in the Compliance API gives JSON. Do any transparency log endpoints return binary?**

Two do, and both respond with `application/octet-stream` in the format that C2SP tlog-tiles, the open specification for serving such logs, defines. They are part of the Access Transparency transparency log, which is in beta.

| Resource | Request | Body |
| --- | --- | --- |
| Hash tile | `GET /v1/compliance/transparency_log/tile/{level}/{index}` | 32-byte SHA-256 hashes, concatenated |
| Entry bundle | `GET /v1/compliance/transparency_log/tile/entries/{index}` | Consecutive leaf entries, each preceded by its length as a big-endian `uint16` |

A hash tile splits into fixed 32-byte pieces, and it is the unit tlog-tiles clients use to compute proofs on their own. An entry bundle is read by taking a length prefix, then that many bytes, and repeating.